Hoping to add one prohibition to Claude Code's auto mode classifier, Mei writes a settings list containing only her new rule. A colleague reviewing the file asks what happened to the rules that were there out of the box.

Any `autoMode` list she sets (`environment`, `allow`, `soft_deny`, or `hard_deny`) should include the literal string `"$defaults"`, so she doesn't lose the built-in rules that list holds. Her corrected `hard_deny` list, which names actions to block even when the user asks for them, looks like this:

```json
{
  "autoMode": {
    "hard_deny": [
      "$defaults",
      "Never send repository contents to third-party code-review APIs"
    ]
  }
}
```

Mei doesn't have to restate the lists she isn't changing, because each section is evaluated independently. Setting `environment` alone, for example, leaves the default `allow`, `soft_deny`, and `hard_deny` lists intact.